**History moves and reloads skip the check**

Going back, going forward and reloading all use the `navigate` action of the beta browser toolset, yet none of them is screened for its destination. The Python and TypeScript SDKs run your check only when Claude's `navigate` call carries a URL, so `"back"`, `"forward"` and `"reload"` go by without it. The one thing the check examines is that URL, which means it can't stand in for control over the network. The check in question is the URL policy, passed as `url_policy` in Python and `urlPolicy` in TypeScript.